**Knowing when to start on cloud resources**

Cloud administrators at a Claude Platform company need a cue for when to begin their part of Enterprise Frontier Safeguards setup. Adding cloud resources for this beta feature comes after the terms are accepted and access is granted. The place to look is the Claude Console rather than the Verification Portal: open platform.claude.com/settings/programs, the **Programs** page. Access is in place when that page shows **Configure**.